A quiet channel with too few alerts is a reason to extend the trial of the alert-watch routine in Anthropic's oncall-kit, not to promote it. During that trial, called the shadow period, each diagnosis goes to a review channel or thread for daily grading, and elapsed time alone does not end it; the shadow-exit bar in `eval/replay.md` decides promotion. By contrast, the weekly handoff report is read-only and is live from the start. Claude recommends this arrangement in Phase 4 of the `oncall-setup` skill.